For a classroom demo, a teacher wants a short Python script that prints a helper agent's haiku to the console as the words arrive. Tracking partial messages in data structures feels like too much for ten minutes of screen time.

A minimal preview loop on a Claude Managed Agents (beta) session thread stream works without the SDK's accumulator helper. Opt in to event deltas, print each fragment, then print the finished message:

```python
with client.beta.sessions.threads.events.stream(
    child_thread.id,
    session_id=session.id,
    event_deltas=["agent.message"],
) as stream:
    for event in stream:
        match event.type:
            case "event_delta":
                print(event.delta.content.text, end="")
            case "agent.message":
                print()
                for block in event.content:
                    if block.type == "text":
                        print(block.text, end="")
                print()
            case "session.thread_status_idle":
                break
```

The second printout matters. Under load the server might shed deltas, leaving only the start of the haiku on screen. The buffered `agent.message` is the authoritative record and still arrives complete.